**Incident review: three misread subagent threads in a Managed Agents session**

*Context.* A team ran a Claude Managed Agents multiagent session (beta) in which a coordinator split a batch of records among subagents, each on its own thread. Tools used the `auto` permission. None of the threads belonged to a workflow run.

*Observation 1: a subagent reported a failed step that the operator never saw.* The operator watched only the primary stream. The server had denied the call under `auto`, and such denials stay on the originating thread. The event and the error tool result were on the subagent's own stream, and the subagent had continued working after the denial.

*Observation 2: an interrupt produced no reply from the model.* A second subagent was waiting in `requires_action` for an approval. The operator sent `user.interrupt` with that thread's `session_thread_id`, which limits the interrupt to that one thread, and expected the agent to acknowledge it. Instead, each pending call was closed with the error result `"Tool execution was interrupted before completion. Please retry."`, and `session.thread_status_idle` was emitted again with `stop_reason: end_turn`. This was correct behavior, since the model is not sampled on that path.

*Observation 3: the interrupt was unnecessary.* The operator only wanted to archive the thread. Archiving needs an idle thread, and `requires_action` qualifies as idle, so the parked thread could have been archived as it stood.

*Changes made.* The runbook now interrupts before archiving only when a thread is running. It also warns that workflow run threads differ on both counts: interrupts on them follow the dynamic-workflow rules, and they cannot be archived until their run is no longer open.